Clinical protocol development can draw on comparable trials, on FDA guidance documents and on protocols that have already been published. In Anthropic's anthropics/healthcare repository on GitHub, the Clinical Trial Protocol skill makes gathering that evidence its first step. The instructions live in `references/01-research-protocols.md`, under the title "Step 1: Research Similar Clinical Protocols and Evidence". According to the skill's README, its output is a preliminary protocol, not an official FDA or IRB determination or approval.